The final subagent review in Claude Code's auto mode doesn't withhold the report. When the classifier model flags a finished subagent's work or report, or a separate API safety check refuses the review, the report is still delivered, prepended with a security warning. When the classifier is unavailable for the review, the report arrives with a note to verify the subagent's work before acting on it. This review covers subagents other than agent team teammates.